A recurring report on champion job changes can surface the same move more than once, since nothing records when the last run happened. One remedy is to list moves already reported in the scheduled task's prompt, which lets later runs skip them. Each remaining move is written as "role started [Month YYYY]", ordered newest first, and is never described as new or recent. Claude is given these reporting rules by the watchlist skill in the Common Room plugin.